**Which side opens the connection? A conversation about Anthropic's IP ranges**

A new network engineer, Tomás, was asked to write firewall rules for a company that calls the Claude API directly and also runs an MCP server. He took his draft to his colleague Ingrid.

**Tomás:** Our servers send requests out to the Claude API, so I used Anthropic's outbound list.

**Ingrid:** That's the wrong one. The labels describe traffic from Anthropic's side. "Outbound" means Anthropic is the caller, as when it makes a tool call to our MCP server, and our firewall sees that as incoming. When we're the caller, reaching the Claude API, Claude Console or claude.ai, we want the inbound list.

**Tomás:** What's on it?

**Ingrid:** For IPv4, `160.79.104.0/23` and `153.61.224.0/22`. We restrict outgoing traffic, so both have to be allowed as destinations. They serve claude.ai Team and Enterprise plans as well.

**Tomás:** And IPv6?

**Ingrid:** Add `2607:6bc0::/48`. It's the single IPv6 range listed, and it's inbound. The outbound ranges listed, `160.79.104.0/21` and `153.61.208.0/20`, are both IPv4.

**Tomás:** The `/23` falls inside `160.79.104.0/21`. Can I skip it once the `/21` is allowed for the MCP server?

**Ingrid:** No. The overlap is intended, but a rule that admits connections from Anthropic does nothing for connections we open to Anthropic, and the reverse is true too. Write one rule set per direction.

**Tomás:** Does any of this change if a team uses a cloud platform?

**Ingrid:** Yes. API requests through Claude Platform on AWS or Claude Models on Google Cloud (Anthropic managed) go to the cloud provider's endpoint, so the inbound ranges, IPv4 and IPv6 alike, don't apply to them.